Weeks behind plan and facing a blocker that nobody on her team knows how to remove, a hardware product manager has to tell leadership where the launch stands. The stakeholder-update skill in Anthropic's product-management plugin reserves the Red status, meaning Off Track, for this case in its Green/Yellow/Red framework. Red describes work that is significantly behind plan, has a major blocker or risk without clear mitigation, and will miss commitments unless there is significant intervention. The skill names three examples of such intervention: a scope cut, a resource addition and a timeline extension. It advises using Red when help is genuinely needed, and not waiting until it is too late. Since her launch will slip without one of those interventions, she marks it Red in this update.